A consultant set up workspaces for a furniture retailer's product-description tool in the retailer's Claude Console organization. She has switched the `ant` CLI back to her usual profile and assumes the elevated access is gone from her laptop.

Switching changes only which profile is active. The profile she used for the `org:admin` sign-in, the scope that manages the whole organization, still has its credential stored on disk. Since she won't need it for another admin session, she logs out of that profile by name:

```bash
ant auth logout --profile admin
```

This revokes the profile's tokens on the server and deletes the credential. The name after `--profile` is whichever one she signed in under, here `admin`. Someone who will need the credential for their next admin session can leave it in place.